**The old folder is still on disk, so old files should keep working, right?**

*Our single-host, self-hosted Claude Managed Agents server stores Files API content in a local directory. We're about to switch to another store and won't delete anything.*

Keeping the folder preserves the files, but it doesn't keep them readable. Once the server uses a different file store, files in the earlier directory return a `500` error. That continues until you change the server back to that directory. Files stay in their first store, so the switch doesn't carry them along.

Buckets behave differently: the server can still read an earlier bucket as long as it has access to it. Before you leave a directory, check which messages or sessions reuse files from it by ID. The Files API is in preview on self-hosted servers.